**`add_slide.py`**

`add_slide.py` is the pptx skill's script (Anthropic's `anthropics/skills` repository) for duplicating a slide. It performs every registration a new slide needs and reports what it made, for example `Created ppt/slides/slide17.xml from slide2.xml`. The skill says never to copy a slide file by hand. The script also works directly on a file:

```bash
python scripts/add_slide.py deck.pptx slide2.xml -o out.pptx
```

Without `-o`, it rewrites the input deck in place. A duplicated slide still references its source's chart, SmartArt and embedded-object parts instead of cloning them, so editing one slide's chart changes the other's.